**Q: So makebox-crm-operator in the MakeBox for GoHighLevel plugin relies on the plugin's own skills to do its work, correct?**

Correct. According to the plugin's Claude marketplace listing, `makebox-crm-operator` investigates or operates an authorized GoHighLevel location, and it does so using two things: MakeBox MCP, the Model Context Protocol connection through which the plugin links the GoHighLevel CRM to Claude, and the relevant bundled skills. The skills bundled in the plugin are `makebox-ghl`, `makebox-ghl-agency`, `makebox-ghl-ai-agents`, `makebox-ghl-api`, `makebox-ghl-calendar-sales` and `makebox-ghl-commerce-finance`. Its description covers operating a location as well as investigating one, and in both cases the GoHighLevel location is an authorized one.